Content in a fantasy-football assistant's prompt ages at three speeds: the tool definitions and league rules stay fixed, injury reports refresh each morning, and the chat grows every turn. With only request-wide caching on, the developer cannot get the fixed part and the daily part cached as separate layers.

Automatic prompt caching on the Claude API, the top-level `cache_control` field, places exactly one breakpoint. A prompt with several stability boundaries needs explicit `cache_control` markers at those boundaries. Prompts render as `tools`, then `system`, then `messages`, so a marker on a system block also covers the tools before it:

```json
"system": [
  {"type": "text", "text": "<league rules>", "cache_control": {"type": "ephemeral"}},
  {"type": "text", "text": "<today's injury reports>", "cache_control": {"type": "ephemeral"}}
]
```

When the injury reports change, the first breakpoint is unaffected. A request has 4 breakpoint slots, so a third can cover the conversation.